A non-interactive Claude Code run can be held up at its first turn while MCP servers finish connecting. Two changes in release 2.1.274, dated September 17, 2026, addressed that wait. In `--input-format stream-json` sessions, the opening turn no longer paused for as long as 2s for servers still connecting when tool search defers their tools; the tools came on a later turn. To put a limit on the first non-interactive turn's wait for connecting MCP servers, the release added the environment variable `CLAUDE_CODE_MCP_STARTUP_WAIT_MS`, where a value of `0` tells Claude Code not to wait.